**Write scopes on an Enterprise Admin API key**

An Enterprise Admin API key is the credential for plugin and connector request writes in Claude Enterprise; a Compliance Access Key only reads them. With `write:plugins`, the admin key creates, changes or deletes plugins and changes installation settings or a marketplace's settings. With the write scope for connector requests, it approves or denies requests and sets or removes blocks. Those connector writes go through the Connectors API, a beta that needs `anthropic-beta: ce-connectors-2026-09-16` and is unavailable with HIPAA readiness enabled.